**What happens at a session or deployment budget**

A session budget in Claude Managed Agents (beta) pauses the session and each of its threads once spend reaches the cap, although requests in progress can still complete. A deployment budget is the same cap, applied individually to each session that the deployment starts. Three sessions from one deployment each have their own cap. Both kinds limit spending only and put no restriction on what the agent does before the cap is reached.